**Reading empty results when you offer Enterprise Frontier Safeguards**

Several lookups that a platform makes for its Enterprise Frontier Safeguards (EFS) customers can return nothing. Each kind of nothing means something different.

| What is missing | What it means |
| --- | --- |
| The user profile named by `data.user_profile_id` in a `user_profile.program_status_updated` webhook event (404 error) | The profile was deleted. |
| `programs.efs`, after you removed the eligibility mark | Expected. |
| `programs.efs`, when you didn't remove the mark | A problem: follow "A customer has no status". |
| A Safety Case in a poll filtered by `user_profile_id` | Inconclusive, since the filter can miss one. |
| Both `user_profile_id` and `resource_details.id` on an Access Transparency record | The record names no customer. |
| An Access Transparency record for Sealed Safety Data on Claude Platform | Currently none exists for safety data in a bucket. |

A few rows need more detail. The 404 in the first row comes from retrieving the profile. A 403 or 404 while registering the organization webhook endpoint is unrelated to deletion and is handled with the webhook registration fixes.

An empty `programs.efs` (C#, Go: `Programs.Efs`) is `null` in JSON, `None` in Python and Rust, `nil` in Ruby, and `Optional.empty()` in Java.

To settle the inconclusive row, list Safety Cases without the parameter and match `transcripts[].user_profile_id` (Java: `transcripts[].userProfileId`; PHP: `transcripts[].userProfileID`; C#, Go: `Transcripts[].UserProfileID`).

Access Transparency records go to your Compliance API Activity Feed, not directly to your customers, so look for them there. When only `user_profile_id` is absent, the record may still be traceable: `resource_details.id` holds the message ID, which you match against your log of message IDs.